A chief information officer at a multinational has seen one legal team try the new tools and now must plan how to bring them to offices in several countries without enough staff to do it alone. For organizations planning a rollout of Claude for Legal artifacts, the interactive legal tools Anthropic introduced on October 28, 2026, Anthropic offers two routes. One is to talk to its sales team. The other is to work with an implementation partner, including Accenture, AnswerRocket, Caylent, Deloitte, KPMG, Lazer, Perficient, phData, Protiviti, Provectus, PwC, Sia Partners and Tenex. Anthropic's partner directory gives more information on each. Teams that only want to explore first can browse the gallery in Claude.